A Python price comparison bot on Claude Opus 5.6 returned validated JSON nicely until its developer let Claude search the web. Now the helper that parses the response no longer finds the JSON.

The helper is `client.messages.parse()`, which validates structured outputs (responses held to a JSON schema) on the Claude API. In the Python and TypeScript SDKs, `messages.parse()` reads the first `text` block of the response, while the JSON is to be read from the last one. With server tools such as web search, call `messages.create()` instead, pass the schema through `output_config.format`, and read the last `text` block once `stop_reason` is `end_turn`.

For requests that stay on `messages.parse()`, two behaviors need handling in both SDKs. It raises an error on cut-short JSON, and `parsed_output` is null when `content` is empty.